**An MCP query returns 250,000 characters**

A result of 250,000 characters from an MCP (Model Context Protocol) tool does not reach a Claude Managed Agents agent in one piece. The agent sees a shortened preview along with a file path, and the full text waits at that path in the sandbox, where the `read` tool can open it. Any tool result above 100,000 characters is handled this way, through automatic offloading of large tool outputs.